# Timeline of a Post-hoc Analyzer run in skill-creator

This sequence follows the skill-creator plugin's Post-hoc Analyzer agent, which explains why one skill won a blind comparison, from the verdict to the saved file.

**Before the run.** The blind comparator determines a winner and its output JSON is available at `comparison_result_path`.

**Step 1.** The analyzer reads that output. It notes which side won (A or B), the reasoning and any scores, and seeks to understand what the comparator valued in the winning output.

**Step 2.** It reads both skills.

**Step 3.** It reads both transcripts.

**Step 4.** It analyzes instruction following.

**Step 5.** It identifies winner strengths.

**Step 6.** It identifies loser weaknesses.

**Step 7.** It generates improvement suggestions.

**Step 8.** It writes the structured analysis to `{output_path}`.

The saved file is JSON, and its six top-level keys are `comparison_summary`, `winner_strengths`, `loser_weaknesses`, `instruction_following`, `improvement_suggestions` and `transcript_insights`. The template opens with the summary, which has four fields:

```json
"comparison_summary": {
  "winner": "A",
  "winner_skill": "path/to/winner/skill",
  "loser_skill": "path/to/loser/skill",
  "comparator_reasoning": "Brief summary of why comparator chose winner"
}
```

Two other keys pair the sides directly. Under `instruction_following`, the winner and the loser each have a `score` and a list of `issues`. Under `transcript_insights`, `winner_execution_pattern` and `loser_execution_pattern` describe how each run unfolded.